In a spreadsheet, the maker of a meditation app subtracts one column from another. A model judge rated each Claude-written guided script out of ten for how calming it felt, once for the old prompt and once for the new, and the difference is too small and shaky for him to trust.

"Calming" is a fuzzy criterion, and model judges are better at "which of these two is better" than at placing a single output on an absolute scale. For fuzzy criteria, pairwise comparison therefore tends to be more accurate than scoring each side separately and subtracting. In a pairwise setup, one judge call receives the session request along with both scripts and chooses between them. The developer replaces his two rating passes with that single head-to-head call per case and reports how often the new prompt wins.